**Q: Why do I see three nearly identical skill sharing names in our Compliance API activity data? Are they duplicates?**

They are three different Claude.ai settings, each with its own update type in the `updates` array of a `ClaudeOrganizationSettingsUpdated` activity. The type `claude_ai_skill_sharing_enabled` records a change to the skill sharing setting. The type with `org` in its name, `claude_ai_skill_sharing_org_enabled`, covers organization-wide skill sharing. The one with `group`, `claude_ai_skill_sharing_group_enabled`, covers group-based skill sharing.

```json
{
  "type": "claude_ai_skill_sharing_group_enabled",
  "previous_value": false,
  "current_value": true
}
```

Each of the three has `current_value` and `previous_value` fields that are boolean or null. Compare the full `type` string when you parse results from `GET /v1/compliance/activities`, since all three names begin with `claude_ai_skill_sharing_`.